The Binder Gauntlet back-tests page tells users to "keep the limits attached when the numbers travel". It names four: the negative controls are only presumed negatives, the constructs tested are not the marketed formats, the reference proteins are survivors that validate no threshold, and the confidence scores from structure predictors are not measurements of binding affinity.